Deciding which self-service analytics practices to adopt calls for agreement inside the organization, since not every practice fits every data team. Five questions frame that agreement. How much does a correct answer matter now compared with later? How is business complexity expected to change? How technical is the audience for the output? What will the company pay for better accuracy? What is its comfort with access controls and internal data privacy? The list comes from Anthropic's data team, which published it in June 2026 in its article on self-service analytics with Claude.